A `document` block that points to a Claude Files API file can carry two extras beyond `type` and `source`. The `"title"` field gives the document a name such as `"Q4 Report"`. The `"citations"` field, set to `{"enabled": True}`, enables citations. Both are optional in a Messages API request. In this Python example, `uploaded` is the object returned by `client.files.upload`:

```python
{
    "type": "document",
    "source": {"type": "file", "file_id": uploaded.id},
    "title": "Q4 Report",
    "citations": {"enabled": True},
}
```